To get a live preview, the maker of an email-template builder stopped using tools. Claude now prints HTML as plain text between home-made markers, and a brittle regular expression digs it out. He would prefer a proper `save_template` tool again, provided the preview still fills in gradually.

Fine-grained tool streaming removes the need for the markers. It streams a tool's input as Claude generates it, without the API buffering or validating it. Developers reach the feature through the Messages API, the one API listed as supporting it, where its status is Available for all models.

He defines the tool with `eager_input_streaming` set to `true` and enables streaming. The client starts an empty string at `content_block_start`, appends each `partial_json` fragment, and parses at `content_block_stop`. Since the result might be invalid JSON, that parse has to be guarded.